**Seeing Code Review cost by day**

*Q: I track our team's spending on Code Review and want to know what we're billed each day, and ideally what is setting off the reviews that cost the most. Is there a view for that?*

A: There is, on the Code Review analytics page. In the Claude Code 2.1.359 release (January 5, 2027), Code Review added a chart to the cost card on that page. The chart shows billed cost per day, split by what started each review. That covers both parts of your question: the daily figures show when the cost was billed, and the split lets you compare how much comes from each way that reviews were started. Open the analytics page and look at the cost card.